The `page` cursor on the Claude Compliance API local session messages endpoint is valid only for the session and sort order it was issued under. Sending it with another session or another `order` returns 400 as an invalid cursor. Cursors in a walk also expire 24 hours after the walk's first page, and an expired one returns 400 Bad Request. Restart without `page` in that case; the new walk reflects the current retention boundary. The endpoint serves Claude Enterprise organizations and covers sessions on users' machines.